**After an admin force-signs me out via the API, does Claude Code keep working on its existing login?**

It does not. The Claude API's Sign Out User endpoint, part of the beta Organization endpoints, ends the OAuth tokens that were issued to the member for that organization:

```
POST /v1/organizations/users/{user_id}/sign_out
```

With those tokens ended, apps such as Claude Code have to sign in again. This happens in addition to the call's other effects, which are ending the member's sign-in sessions and removing their trusted devices wherever they use Claude. You stay a member of the organization, since Sign Out User does not remove anyone.